Mismatched scope, repeated views, mixed hosts and web/app stream scope are the points audited in Google Analytics 4 landing-page and page-path/content reports by one skill in the Claude plugin GA4 Skills by Automations.app. Building actionable content comparisons is part of the same skill, which is listed as `ga4-landing-view-grain`.